Priya, an analytics engineer at a logistics firm, has to write down how her shipping tables work so that an AI agent can pick the right one. She doesn't know what headings to use.

Anthropic's June 3, 2026 article "How Anthropic enables self-service data analytics with Claude" offers a skeleton for per-domain reference docs, written for retrieval by an LLM and titled "[Domain] Tables". Its outline is:

```
# [Domain] Tables
## Quick Reference
### Business Context — [what this domain means in plain words]
### Entity Grain — [what one row represents]
### Standard Hygiene Filter — [the filter every query in this domain applies]
## Dimensions
## Key Tables
## Gotchas
## Best Practices / Common Query Patterns
## Cross-References
```

Priya would replace "[Domain]" with her own area and fill each heading. Dimensions records how key dimensions are encoded and how one concept is named differently across tables.